A 90-day history of Claude usage or cost can't be read in one call to the Usage and Cost Analytics API (beta). The widest span for a request is 31 days, dropping to 24 hours with one-minute (`1m`) buckets, so the 90 days must be divided into several requests. How far back you can reach is capped too: nothing earlier than 2026-01-01 and nothing older than 456 days. Those two floors apply to `starting_at`, which every request must include.